**Worked example: one morning's downtime log**

Suppose a plant runs the daily-production-report skill from the Claude for Manufacturing plugin on a downtime export of 39 events. The skill's instructions to Claude shape the log in four moves.

The first concerns reason codes. Eighteen events are coded `Other` or left blank. Claude counts those events and their minutes before ranking anything and states the share as its own finding: "18 of 39 events, 46%, carry no usable reason code." Only named codes go into the cause ranking, with a caveat that the picture is incomplete by that share. According to the skill, a priced table with `Other` in row 1 is the single most common way this report has been wrong.

Next comes a row with impossible times. The consolidated dataset marks such rows `end_before_start` or `duration_mismatch`; on a raw export Claude tests for them in code. The row counts as an event, its minutes are held out of every total and the minutes ranking, and the exclusion is printed beside the ranking: "DOOSAN-PUMA-07, 4 Aug: ends 14:01 after starting 14:05, 56 minutes stated, not counted." Claude picks no figure for it.

Then the log is ranked twice, by total minutes and by frequency, and both rankings are shown. One long outage and forty chronic small stoppages can add up to the same minutes, the small stoppages are usually more fixable, and a single ranking hides whichever problem it does not sort by.

Last, the downtime needs an hourly rate. Claude uses `MFG_DOWNTIME_COST_PER_HOUR` if it is set, then a confirmed rate in the plant profile, then a placeholder there labelled "placeholder rate — not confirmed," and names the rate's origin next to the priced downtime. With no rate at all, only scrap is priced and the report says plainly that downtime is unpriced.